IP allowlisting (beta) makes a leaked API key or a stolen sign-in much harder to use by accepting covered requests only from listed addresses, but a shared proxy can weaken that protection. If the proxy's address is on the list, an attacker holding the key or sign-in could potentially use it by going through the same proxy. Weigh this before adding such an address in a Claude Platform or Claude Enterprise organization.